Having forked a weather-alerts starter project, a hobbyist adds one Claude Managed Agents definition and is tempted to sync the entire checkout rather than type a path. He has read perhaps a tenth of the files.

Naming his own file is the safer call. Given `.` or any directory, `ant apply` (the Anthropic CLI's sync command, `ant` 2.18.0 or later) walks it to any depth and applies everything that looks like a resource. Other tools use the same names: conda has `environment.yml`, Kubernetes projects have `deployments/` folders, and Claude Code plugins match as well. A cloned repo can also hold files that its user never read.

```sh
ant apply --dry-run -v agents/alerts.md
ant apply agents/alerts.md
```

The command still applies whatever that file references, and the plan covers anything `claude-lock.json` already tracks. A coding agent passes `.` or a directory only when the user asks for the whole tree.